**A question in place of a refusal**

A sandboxed command that tries to reach a new host, or an action that needs checking, could be refused when the safety check was unable to run. As of December 7, 2026, more of those situations produced a question to the user rather than a refusal. The release note said "more cases", not every case. This was a change to auto mode in Claude Code 2.1.339.